**Q: How do I keep track of a Zoom Virtual Agent conversation starting and finishing, and how do I shut the chat down?**

The last two steps of the lifecycle pattern in the `build-zoom-virtual-agent` skill cover this. The skill belongs to the partner-built Zoom plugin for Claude in the GitHub repository anthropics/knowledge-work-plugins. In step five, the integration handles the conversation lifecycle through `engagement_started` and `engagement_ended`, along with UI state. In step six, it ends the chat with `endChat` and cleans up listeners. The skill puts the cleanup in the same final step as `endChat`, so ending the chat is only one of that step's two jobs.